**"Leave this copy and delete it" gets refused**

A data engineer finishes an experiment inside an isolated working copy and tells Claude, mid-session, to exit the copy and remove it. The first attempt is refused. The copy came from her team's `WorktreeCreate` hook, a Claude Code hook that builds worktrees in place of the default `git worktree` behavior.

Claude Code removes a worktree during a session through the `ExitWorktree` tool. For a hook-created worktree, expect that tool to refuse unless Claude passes this parameter:

```
discard_changes: true
```

She first confirms that nothing in the directory is worth keeping, then tells Claude that the changes may be discarded. When Claude removes the worktree with `ExitWorktree`, the team's `WorktreeRemove` hook runs. Had the team configured no such hook, Claude Code would remove the path as `git worktree remove --force` would, leaving a worktree that git doesn't recognize on disk.